Every quarter, Owen, a grants officer at a small charity, needs a funding report that meets a fixed checklist. He would like to hand the job to an agent that keeps revising until the checklist is met, without chatting it through each draft.

Outcomes in Claude Managed Agents do this: they turn a session from a conversation into graded work. The client sends a `user.define_outcome` event after creating the session, and the agent starts immediately, with no separate `user.message` needed. Alternatively, it can be passed as the one `user.define_outcome` in the session's `initial_events`, which creates and starts the session in a single call.

The event has three fields. `description` states the task. `rubric` is required and would hold Owen's checklist. `max_iterations` is optional, with a default of 3 and a maximum of 20.